# How to Move a User Between RBAC Groups with the Claude API

Moving a User from one RBAC Group to another can be done with the member endpoints in the Claude API's organization endpoints. In the requests below, `{rbac_group_id}` stands for the group being addressed and `{user_id}` stands for the User.

**Step 1: Consider how each group was provisioned.** If an identity provider provisioned a group, its source type is `"scim"`, and its membership cannot be modified via the API. Because this rule covers both adding and removing, a move through the API requires that neither the old group nor the new group has that source type.

**Step 2: See who belongs to the old group.** Call List RBAC Group Members, which lists the members of an RBAC Group, with the old group in the path:

```
GET /v1/organizations/rbac_groups/{rbac_group_id}/members
```

**Step 3: Put the User in the new group.** Add RBAC Group Member adds a User to an RBAC Group. It uses the same path pattern as the list call with the POST method, and here the placeholder refers to the new group:

```
POST /v1/organizations/rbac_groups/{rbac_group_id}/members
```

**Step 4: Take the User out of the old group.** Remove RBAC Group Member is called with DELETE, and its path names both the group and the User. Fill in the old group for this request:

```
DELETE /v1/organizations/rbac_groups/{rbac_group_id}/members/{user_id}
```

**Step 5: Review the result.** Repeat the GET request from Step 2 once for each group to list the members of both after the change.